While designing an internal code-review assistant, a platform engineer wonders what information a model should be given besides the flagged line itself. Semgrep's approach, described in Anthropic's case study on its use of Claude in Amazon Bedrock, is one answer. The cybersecurity company's AI features rely on a variety of prompt chains, which are sequences of linked prompts, together with evaluation loops. These reference two kinds of input. The first kind is project-specific: dependencies, prior fixes and dataflow traces. The second kind comes from Semgrep's non-AI analyses. The model therefore works from facts about the particular project as well as from results that Semgrep's conventional analysis produces. Semgrep compares how different models perform on these prompt chains through a rigorous evaluation process.